The owner of a wedding-photography studio wants an email, not a silent retry loop, whenever a payment problem stops the Python script that writes gallery captions with the Claude API. Her freelance developer needs a dependable way to recognise that case.

A billing or payment problem comes back as HTTP 402, and its error type string is `"billing_error"`. The two identify the same response. The Python SDK exposes the string on the `.type` property of `APIStatusError`, its base class for non-2xx responses:

```python
try:
    msg = client.messages.create(...)
except anthropic.APIStatusError as e:
    if e.type == "billing_error":   # HTTP 402
        ...  # email the owner and stop
```

A 402 is not retryable, so the script should stop instead of sending the request again. It is also separate from `"permission_error"`, which is HTTP 403, and from a monthly spend cap, which arrives as a 429 with type `"rate_limit_error"`.